**Q: Two of my Claude Code hooks fire on the same event and both add context. Which one wins? Also, one of them prints text containing `<system-reminder>`. Is that a problem?**

Neither hook overrides the other. When several hooks return `additionalContext`, the JSON field that passes a string into Claude's context window, for the same event, Claude receives all of the values. The 10,000-character cap is measured on each string separately.

As for the tag, Claude Code itself wraps `additionalContext` in a system reminder. If your string contains an opening or closing system reminder tag, Claude receives that tag escaped. For example, `<system-reminder>` arrives as `&lt;system-reminder>`.